Picking between one and three hex colors while seeing the names Red, Green and Blue is the scenario that MCP (Model Context Protocol) proposal SEP-1330 (created 2025-08-11) used to illustrate labeled multiple choice in elicitation:

```json
{"type": "array", "minItems": 1, "maxItems": 3, "items": {"anyOf": [{"const": "#FF0000", "title": "Red"}, {"const": "#00FF00", "title": "Green"}, {"const": "#0000FF", "title": "Blue"}]}, "default": ["Green"]}
```

The options sit under `anyOf`, and `default` is written as `["Green"]`, matching a `title` rather than a `const`. The proposal labels this example "Multi-Select with Titles". Since the Final SEP is not updated, verify the shape against the current MCP specification.